One button in a code editor plugin for e-bike display software sends the open file to Claude Fable 5.1 with a fixed question. Users report that the button is sometimes refused, though their code only draws speed and battery readouts. The fixed question is:

```text
Does this program compile without errors?
```

Compile-check phrasing like this is one of the situations that make false positives from Claude Fable 5.1's safety classifiers more likely. A false positive is a benign request that gets blocked, and it returns `stop_reason: "refusal"`. The recommended change is to ask about bugs instead:

```text
Are there any bugs in this program?
```

The plugin developer edits one string. The new wording lowers the chance of a false refusal, but false positives can still occur.